`POST /v1/sessions/{id}/events` is the Claude Managed Agents endpoint for sending events to a session. The `{id}` segment is the ID of the target session. In the Python SDK, the matching call sits in the beta namespace as `client.beta.sessions.events.send`, which takes the session ID first and a list of event objects in `events`:

```python
client.beta.sessions.events.send(session.id, events=[...])
```

Each entry in the list has a `type`, such as `user.message` or `system.message`.